**`read_console` (browser toolset, Claude beta Messages API)**

`read_console` is a tool in the Claude beta Messages API's `browser` toolset that returns a tab's console output: log entries, errors and warnings, one line per entry. The output covers what has accumulated since the driver attached to the tab and since the last read. One caution applies. For a tab that existed before the driver attached, an empty result does not mean there was no traffic.

```json
{
  "type": "tool_use",
  "id": "example_id_1",
  "input": {},
  "name": "read_console",
  "toolset_name": "browser"
}
```